**Will our reviewers see the thinking blocks in a flagged message?** That's the part I most wanted for the investigation. Also curious whether our MCP credentials show up.

Neither appears. The Safety Cases API (beta) returns the stored request and response in `details.content`, and Anthropic alters that content:

- Thinking blocks are removed.
- MCP server tokens are redacted.
- Some URLs are shortened to just their host.
- An image or a document can come back as resized images or as a placeholder.

So a reviewer working on a Safety Case may see a host where the original had a full link, or a placeholder where a document was attached. These differences are expected, because the content is not an exact copy of the exchange.